**Getting finance numbers explained, reviewed and repeated**

A board update, a budget summary and variance commentary all start from a team's own figures and need review before they go out, and some deliverables, such as a weekly cash summary or a post-close flash report, come back regularly. Claude covers these needs after it has access to the team's finance tools and work. The result can be a doc, slides, or a dashboard; reviewers can change it themselves or comment for Claude to revise it; a project holds files and instructions like a reporting template or account mapping; and a skill or a schedule handles the repeats.